**Q: If a node already has the sandbox image, surely self-hosted Claude Managed Agents on Kubernetes doesn't care whether my registry is up?**

With the default settings it does care: sandboxes can't start while your registry is down. To have them use images that are already on the nodes, change the pull policy in `cma-values.yaml`, the values file for the sandboxes chart:

```yaml
image:
  registry: us-docker.pkg.dev/my-project/cma
  pullPolicy: IfNotPresent
```

The setting comes with one rule. Never reuse an image tag under `IfNotPresent`, because nodes would keep running the old image instead of the one you pushed.